Assumed-role authentication lets an organization connect its identity provider to Claude in Amazon Bedrock, the Messages API on the `bedrock-mantle` endpoint. SAML, OIDC and AWS Identity Center are the provider types that it works with. An administrator creates an IAM role and names the provider in the role's trust policy. Developers then assume that role to reach Claude. Each session is limited to a maximum of 12 hours, so this path does not give the long-lived access that a Bedrock service role gives.